**After I granted Graph consent for the Claude Office add-ins, my browser landed on pivot.claude.ai. Doesn't that mean Anthropic just received a token for our mailboxes?**

No token was in that redirect. The Microsoft Graph consent link uses Microsoft's admin-consent endpoint, and Microsoft's specification limits the redirect to the outcome of the consent. The URL sent to `pivot.claude.ai/auth/callback` holds two values: `admin_consent`, a boolean, and `tenant`, your tenant ID. It never contains an access token, and it never contains an authorization code either.

The callback page does nothing beyond showing a confirmation message. The add-in obtains the actual Microsoft Graph access token in a separate step, on the user's machine.